To see how a founder's interview answers map to Claude Managed Agents (CMA) primitives, the file to open is `interview-to-config.md`. For the primitives themselves and their limits, inventoried from the public docs, there is `cma-primitives.md`. Sourced example agents and production proof points are in `examples-bank.md`, while a sample overview page and build sheet are under `ui/`. All four paths belong to Anthropic's GitHub repository anthropics/launch-your-agent.